**Q: Default values for the /math-proof:siege settings?**

The siege skill of the math-proof plugin for Claude Code uses these seven defaults: ESC_ROUND = 4, WAVE = 4, WAVE_DEEP = 10, MAX_ROUNDS = 14, MIN_ROUNDS = 4, REFINE_STEPS = 2 and MAX_COMMIT = 9. By default, then, a run lasts at most 14 rounds, with up to 4 queries (questions sent to workers) per round before round 4 and up to 10 from round 4 on. The invoking message can override any of them by name, with NAME=value tokens placed before the problem:

```
/math-proof:siege MAX_ROUNDS=8 WAVE_DEEP=6 <problem statement>
```

Settings you don't name keep their defaults.